The MCP (Model Context Protocol) Python SDK, in the GitHub repository modelcontextprotocol/python-sdk, holds the reference for the current authorization server metadata discovery logic, according to Anthropic's draft announcement on removing Claude.ai's path-aware fallback. The file it points to is:

```
src/mcp/client/auth/utils.py
```

That draft lives in anthropics/claude-ai-mcp, and it asks anyone with questions about the change, or in need of help migrating an MCP server, to open an issue in that repository.